**Letting the server use its bucket on each cloud**

For a self-hosted Claude Managed Agents server on Kubernetes to work with the bucket behind its Files API (preview), it has to be granted access. Azure Blob Storage calls for the Storage Blob Data Contributor role, while Google Cloud Storage calls for Storage Object User. Amazon S3 takes individual permissions: listing, getting, putting, and deleting objects, plus aborting multipart uploads. In all three cases, the recipient of the grant is the server's workload identity.